Version 1.47.0 of `anthropic-sdk-go`, Anthropic's Go SDK, was released on 2026-06-05 and began requiring Go 1.24. A project built with an older Go toolchain does not meet the requirement that this release set. The same version also marked Claude Opus 4.1 as deprecated.